An illustrator has been asked to draw a character for a friend's little desk gadget and wants to know how many moods to plan before sketching anything. The gadget runs the example desk pet from Anthropic's claude-desktop-buddy repository, an ESP32 device that reacts to Claude Cowork and Claude Code over Bluetooth Low Energy (BLE).

The answer is seven. The pet's states are `sleep`, `idle`, `busy`, `attention`, `celebrate`, `dizzy` and `heart`, and each has its own trigger and its own animation. A custom character pack names the same seven keys in the `states` object of its `manifest.json`:

```json
"states": {
  "sleep": "sleep.gif",
  "idle": ["idle_0.gif", "idle_1.gif", "idle_2.gif"],
  "busy": "busy.gif",
  "attention": "attention.gif",
  "celebrate": "celebrate.gif",
  "dizzy": "dizzy.gif",
  "heart": "heart.gif"
}
```

Each value can be one filename or an array, so the illustrator can plan one 96px-wide GIF per state and add extras where variety helps.